`messages` grows by three entries over a Claude API turn that mixes a server tool (run by Anthropic) with a client tool (run by your code). In the Python SDK, the history for later requests looks like this, where `response` is the first reply, `tool_results` holds your `tool_result` blocks, and `continuation` is the second reply:

```python
messages = [
    *messages,
    {"role": "assistant", "content": response.content},
    {"role": "user", "content": tool_results},
    {"role": "assistant", "content": continuation.content},
]
```

The order is the same as for any other tool-use exchange.